**Either-or: what keeps the client from raising an error**

One of two settings must be present for an SDK client (beta) on Claude Models on Google Cloud (Anthropic managed) to avoid an error: a base URL or a workspace ID. The workspace ID is recognizable by its `wrkspc_` start and is shown in the Claude Console at Settings > Workspaces, which means a person without Console access asks a colleague who has it. It goes in `ANTHROPIC_GOOGLE_CLOUD_WORKSPACE_ID`. The alternative, a base URL, goes in `ANTHROPIC_GOOGLE_CLOUD_BASE_URL`.

```bash
export ANTHROPIC_GOOGLE_CLOUD_WORKSPACE_ID=wrkspc_...
```